A newsroom tooling team generates its lead agent's helper list from a spreadsheet of desks: politics, science, sports and so on. The sheet has grown to 23 rows, and the script also adds the lead itself twice, to get two copies of it.

Both choices break the roster limits in Claude Managed Agents (beta). The roster, `subagents.predefined_agents` in the coordinator's `multiagent` field, accepts up to 20 entries, and `self` (the coordinator itself) may appear at most once. The team should merge desks into 19 agents or fewer if `self` takes a slot. The second `self` is unnecessary, because each rostered agent can be spawned many times.

In the Python SDK, with `desk_agents` holding previously created agents:

```python
multiagent={
    "type": "multiagent_20261001",
    "subagents": {
        "type": "enabled",
        "predefined_agents": [a.id for a in desk_agents] + [{"type": "self"}],
        "inline_agents": {"type": "disabled"},
    },
    "workflows": {"type": "enabled"},
}
```